The Claude in Chrome side panel is one of the places where Claude Cowork, Anthropic's agentic product for multi-step knowledge work, can run. It is supported on all paid plans: Pro, Max, Ultra, Team and Enterprise. Opening the panel starts a Cowork session directly. Enterprise plans carry an extra condition, because an owner has to enable two things first: Claude in Chrome and Cowork in the cloud.